One repository in the `acme-labs` GitHub organization should become read-only, or leave a Claude Tag Bundle altogether, while the rest stay writable. If the write access list grants them through `acme-labs/*`, spell out the ones to keep in place of that entry. Doing so gives up coverage of repositories that Claude's GitHub App reaches later, and it counts as an addition, which organizations with restricted changes can't make. In the beta Claude Tag API for Claude Enterprise organizations only, this is how you narrow an `owner/*` entry.